Usage limits in Claude Cowork are easier to stay within if you adjust how you hand over work. Group related work into one task instead of several. Start a new conversation for unrelated work so that Claude isn't carrying extra context. Tell Claude when a quick answer is all you need, not a file or finished deliverable. Your current usage is shown in Settings > Usage.